**Our team assumed the MCP Registry is a finished, stable service, so whatever we publish will stay put. Is that right? And who do we tell if something breaks?**

That assumption goes too far. The MCP Registry, where Model Context Protocol servers are published, is currently in preview and has not reached general availability. Until it does, breaking changes may occur, and so may data resets, which means you should not count on today's behavior or stored data staying exactly as it is. When you run into a problem, report it on GitHub, in the issue tracker at https://github.com/modelcontextprotocol/registry/issues.